**Joining, muting and unmuting audio on Windows**

Connecting to VoIP, muting someone, unmuting someone and attaching an audio listener are all methods on one object in the Zoom Windows Meeting SDK. They are `JoinVoip()`, `MuteAudio(unsigned int userid, bool allowUnmuteBySelf = true)`, `UnMuteAudio(unsigned int userid)` and `SetEvent(IMeetingAudioCtrlEvent* pEvent)`. All four are pure virtual and report their outcome as an `SDKError`. The interface that declares them, together with other control methods, is `IMeetingAudioController`, as shown in the Zoom plugin's architecture guide in anthropics/knowledge-work-plugins.

```cpp
IMeetingAudioController* audioCtrl = meetingService->GetMeetingAudioController();
SDKError err = audioCtrl->JoinVoip();
```